**Reducing a long Claude chat history to a single message**

Collapsing many chat messages into one takes an extra Claude API call from the Anthropic Python SDK. The existing history is sent with a summarization instruction added as a final user turn, allowing up to 4096 output tokens. Only text blocks of the reply are concatenated, and the result becomes the new history with the role `user`. The Claude Cookbook's manual compaction loop (November 2025) runs this step once its token count exceeds `COMPACTION_THRESHOLD`; `SUMMARY_PROMPT` holds the instruction, `MODEL` the model name and `client` the SDK client.

```python
summary_response = client.messages.create(
    model=MODEL, max_tokens=4096,
    messages=messages + [{"role": "user", "content": SUMMARY_PROMPT}],
)
summary_text = "".join(block.text for block in summary_response.content if block.type == "text")
messages = [{"role": "user", "content": summary_text}]
```